**The closed and open states of `Select` in a Claude Code mod**

`Select`, the option picker that a Claude Code mod can draw, has two appearances. Closed, it shows its label and the current option. Open, it lists its options and marks one of them. After the user picks an option, the list closes and the picked option shows as the current one. For a picker labeled "Format" with Markdown, HTML, and Plain text, the closed form in a terminal pane is one line: the label, the current option, and a small down arrow.